An astronomy club wants its Claude agent to run plotting scripts on telescope logs. The scripts need libraries installed on the fly, but the club sees no reason for the agent's workspace to reach the rest of the internet.

In Claude Managed Agents, tools run inside an environment, which here is an isolated cloud container. The Anthropic Terraform provider (beta) defines one with `anthropic_beta_environment`, and its quickstart sandbox has the shape the club is after:

```hcl
resource "anthropic_beta_environment" "sandbox" {
  name = "quickstart"

  config = {
    cloud = {
      networking = {
        limited = {
          allow_package_managers = true
        }
      }
    }
  }
}
```

The `limited` setting restricts outbound access, and `allow_package_managers = true` leaves package registries and code hosts as the only reachable destinations. Creating this resource requires an organization with access to Claude Managed Agents.